**New to Claude on Google Cloud. Do I still need a beta header for Resumable Messages there, or is that only for the direct API?**

You need it there too. Resumable Messages is in beta everywhere it's offered, and cloud platform requests must send `resumption-2026-10-08` as well. Both forms of Claude Models on Google Cloud, Anthropic managed and Google managed, support it. So do the Claude API, Claude Platform on AWS, Microsoft Foundry, and Amazon Bedrock outside AWS GovCloud. As a beta feature, it's provided under your agreement with Anthropic, such as the Commercial Terms of Service, and under the Beta Services section of the Service Specific Terms.